**Q: The Daytona quickstart's webhook app runs on my machine now. Where can I deploy it, and how does Anthropic learn where to send events?**

The orchestrator of the anthropics/claude-quickstarts Daytona demo, `daytona_webhook.py`, can live anywhere that serves HTTPS and can reach the Daytona API. Its README names Fly, Render and a VM behind a tunnel as examples.

Once it has a URL, register that URL in the Console under Manage -> Webhooks for the event `session.status_run_started`. The registration must be in the same workspace as the self-hosted environment. The Console issues a secret of the form `whsec_...`. Export it as `ANTHROPIC_WEBHOOK_SECRET`, replacing the placeholder value used at first launch, and restart the app.